**Q: Wrapping a SaaS API with about 80 endpoints as an MCP server. One tool per endpoint?**

Not at that size. The decision matrix in Anthropic's build-mcp-server skill recommends a remote HTTP deployment for wrapping a SaaS API either way, but the tool pattern changes with scale. A small SaaS API gets one tool per action. A large SaaS API, which the matrix puts at 50+ endpoints, gets search + execute: two tools, `search_actions` to find matching actions from a natural-language intent and `execute_action` to run one by ID. The skill's reasoning is that listing every operation as a tool floods the context window and degrades model performance. With 80 endpoints, go with remote HTTP and search + execute.